The GitHub plugin for Claude Code is used in two steps. First the user connects their GitHub account. After that, they interact with their repositories in natural language, with a request such as "Create an issue for the login bug in my-app repo". The plugin handles authentication and API calls automatically.